Balyasny Asset Management (BAM) runs its AI work on Anthropic's frontier models while building most of the surrounding infrastructure itself. Chief AI Officer Charlie Flanagan said in a September 2026 interview that the in-house parts include the execution harness, data access and review controls. The models are therefore Anthropic's, and most of what surrounds them was made at BAM.